An outage on a fixed calendar date is a predictable failure mode for Claude Enterprise MCP tunnels, and separate reminders are how you prepare for it. Tunnel requests stop succeeding at the moment one of the stack's credentials lapses, even when the other two remain valid. The items to put reminders on are the certificate authority (CA), the server certificate and the connect token.